At an events agency, Farah is writing a bot for webinars-style Zoom meetings, and her client cares about one person's camera only: the keynote speaker's. She has that person's user ID and wants just that feed at a fixed quality.

The meeting-bots guide in the partner-built Zoom plugin for Claude subscribes to a specific user's video in three calls to the Zoom Meeting SDK. It gets the helper with `GetRawdataRendererHelper()`, sets the resolution to `ZoomSDKResolution_720P`, and then subscribes with the user ID, the data type `RAW_DATA_TYPE_VIDEO`, and a delegate.

```cpp
auto* pVideoHelper = GetRawdataRendererHelper();
pVideoHelper->setRawDataResolution(ZoomSDKResolution_720P);
pVideoHelper->subscribe(userId, RAW_DATA_TYPE_VIDEO, new VideoRawDataDelegate());
```

`VideoRawDataDelegate` is Farah's own subclass of `IZoomSDKRendererDelegate`, whose `onRawDataFrameReceived` method takes in the speaker's frames. The resolution is set before the subscription is made.